**Q: I haven't set up a minutes format yet. I assume the board-minutes skill in claude-for-legal just falls back to a standard template?**

No, it does not fall back. The board-minutes skill in Anthropic's corporate-legal plugin looks for a minutes format in the practice-level file `~/.claude/plugins/config/claude-for-legal/corporate-legal/CLAUDE.md`. When that file has no minutes format, the skill tells Claude to run cold-start first, and its wording is explicit: "Do not proceed with a generic format." Cold-start is the plugin's setup interview, which asks targeted questions for each active practice area and writes the relevant sections of your practice profile. You start it with this command:

```
/corporate-legal:cold-start-interview
```